A wedding planning company's new hire inherits the link between Claude and its vendor-contact tools. Asked to add a second machine, she opens the link's page in claude.ai to look for connect tokens and finds no such section.

That absence suggests a research preview tunnel. Running one MCP (Model Context Protocol) tunnel in Claude Enterprise on several clusters or hosts is the right fit for her goal, but a research preview tunnel calls for some reading first. Its page in claude.ai gives it away in one of three ways: it shows a **Beta** badge, it shows **Beta token**, or it has no **Connect tokens** section.

Her page matches the third sign, so she reads "Upgrading from research preview" before adding another install of the tunnel stack with Helm or Docker Compose.